When an accepted Claude Code edit made with the Edit or Write tool adds some lines and removes others, both the additions and the removals are counted. A suggestion that was rejected contributes nothing, and deleting the accepted code afterward subtracts nothing. API customers see the resulting total in the Claude Console's Claude Code dashboard under the name **Lines of code accepted**.